**Q: I just wrote my first Claude Code plugin and want to cut a release. Do I tag it by hand in git, or is there a built-in command?**

There is a built-in command. Claude Code 2.1.118 (April 23, 2026) added `claude plugin tag`, which creates release git tags for plugins and includes version validation.

```
claude plugin tag
```

Git tags matter for plugin updates. Version 2.1.119, released the same day, made plugins that are pinned by another plugin's version constraint auto-update to the highest git tag that satisfies that constraint. The tagging command needs Claude Code 2.1.118 or later, and `claude --version` prints what you have installed.